No downtime is needed to find out whether a self-hosted Claude Managed Agents database backup loads. While your deployment continues to serve clients, you restore the dump into a separate database and watch for errors, and an error-free load is the pass condition. Running a server against that copy is unsafe: unfinished turns in the backup would be rerun, your MCP servers and inference provider would be called, and files stored through the Files API could be deleted. The separate database is named `<database>_restored`, and you drop it when the check is over.